"Tier-3 auditor" refers to the third of three tiers for auditing a case set in the eval health checklist for Claude API evals. Tier 1 runs programmatic checks over every case, and tier 2 closely reads a stratified sample of twenty to fifty cases. The tier-3 auditor scales up a simpler practice: having a strong model read the cases, rubric and graded transcripts to find labels that a reasonable person would dispute.